Repeating the same guidance across conversations is one drawback that Anthropic names when comparing ways to extend an agent. It belongs to prompts, the conversation-level instructions for one-off tasks that stay in context throughout. A second drawback is that the model can't always modify or extend what it has been given. Anthropic attaches this one to fixed functions that are always available and keep their descriptions in context, which its comparison with Agent Skills and MCP servers labels traditional tools.